Token counting on the Claude API leaves dropped thinking blocks out of the count it returns. One way a block gets dropped is by failing the prefix check, which means the content before it changed after Claude produced it, while `thinking.block_binding.prefix_mismatch_behavior` is `"drop_block"`. That setting needs the beta header `anthropic-beta: thinking-binding-controls-2026-08-01` and applies to models with preserved thinking. The returned number doesn't include those blocks even though they were in the request.